Selecting **Archive** on a Claude Enterprise MCP tunnel has two effects to know in advance: the action is permanent, and the tunnel's clusters and hosts are all disconnected. The option is in the three-dot menu at the top of the tunnel's page in claude.ai, where an Owner or Primary Owner selects it. By then the Owner should already have revoked the tunnel's connect tokens and setup tokens, because archiving leaves them unrevoked.